All month, a food truck owner has skipped the category on purchases she wasn't sure about, or picked whichever option meant "someone else can decide." Now she wants a list of everything still unsorted.

The month-end-prep skill in Anthropic's small-business plugin gives Claude a precise test for this. In the QuickBooks transaction register, the field `AccountRef.name` holds each row's account category. The skill tells Claude to flag a transaction as uncategorized when that field is any of the following:

- "Uncategorized Income"
- "Uncategorized Expense"
- "Uncategorized Asset"
- blank or null
- "Ask My Accountant"

The last value counts even though it looks like an ordinary account name, because "Ask My Accountant" is QuickBooks' built-in "I don't know" category. The propane refill that she parked there would be flagged alongside the purchases she left blank.